**Memory tool: rejecting traversal sequences**

The memory tool's handler, the application code that runs file operations requested by Claude through the Claude API, should refuse paths that contain traversal patterns. Reject sequences such as `../` and `..\\`, along with other traversal patterns, and watch for URL-encoded versions such as `%2e%2e%2f`. A simple Python filter for these three examples looks like this:

```python
def has_traversal(path: str) -> bool:
    lowered = path.lower()
    return any(seq in lowered for seq in ("../", "..\\", "%2e%2e%2f"))
```

The filter is one safeguard among several, alongside checking the `/memories` prefix and resolving paths to canonical form.